**What a nightly export misses during a breakdown**

The maintenance tickets nearest in time to a live breakdown are precisely those a nightly export does not yet contain. That gap is the cost of working without a live connector to a maintenance system (CMMS), whether Limble or another, and having no such connector is the default setup. Real-time character is lost, yet the chain completes: its second step reads history from a scheduled export in place of live tickets, and later steps do not change. The skill concerned, breakdown-to-next-report in Claude for Manufacturing, calls itself the chain that changes most in this case.